A user-initiated unlink in Sign in with Claude (beta) happens in the claude.ai account settings, at **Settings > Account** under **External apps you signed in to with Claude**. Anthropic doesn't notify the app about it. The user's refresh token stops working at once, the access token stops within a few minutes, and the ID token stays valid until it expires 10 minutes after issue. The app's refresh for that user then fails with `invalid_grant`.